Before approving a change that freezes the system prompt of a library research helper on Claude Mythos 5.2, the reviewer asks what evidence to demand and in what order.

The change is a preserved-thinking fix: the Claude API invalidates `thinking` blocks after any edit to content already sent. Such fixes are measured in stages.

1. Run the pair diff (`prefix_diff.py`) on the first-break pair, the two requests where a conversation first broke, and confirm that the targeted line has gone.
2. Once that pair is entirely clean, re-run the replay probe on the same slice of test conversations. Compare the share of conversations with a break, and the first-break turn, against the previous kept state.
3. If a quality eval exists and the change is a kind that affects model behavior, re-run the eval too.

Running the probe before the pair is clean would show unchanged breaks.